`Comments are waiting on Artifact: <name>` is a Claude Code notice about an artifact, a live page your session published to claude.ai. Outside plan mode, it appears when you've sent Claude a comment and posting the reply would need your approval. Claude then asks twice: once to read the thread and again to post the reply. A later comment may not produce a notice, in which case you ask Claude to read and reply. In a permission mode that allows posting without asking, Claude reads the thread and replies on its own. Automatic replies need Claude Code v2.1.228 or later.